A nightly Go script at a freight company prints the IDs of the bulk shipment-note classification jobs it has sent to Claude. One morning the report is blank, and nobody can tell whether there were no jobs or the listing failed. The script's author saw no `err` returned by the call and never checked for one.

The call in question, `client.Messages.Batches.ListAutoPaging` in the Claude Go SDK, lists Message Batches (asynchronous groups of Messages API requests). It returns only an iterator, with no separate error value. Errors are read from `iter.Err()` once the `iter.Next()` loop finishes.

```go
iter := client.Messages.Batches.ListAutoPaging(ctx, anthropic.MessageBatchListParams{Limit: anthropic.Int(20)})
for iter.Next() {
    fmt.Println(iter.Current().ID)
}
if err := iter.Err(); err != nil {
    log.Fatal(err)
}
```

With that final check in place, the script logs the error and exits when the listing fails.